**Q: My rollback notes have a blank where the previous `CMA_SANDBOX_WORKSPACE_KEEP` value should be, since we'd never set one. What do I restore it to on Docker Compose?**

Nothing: remove the line. If you added `CMA_SANDBOX_WORKSPACE_KEEP=0` to `.env` only to disable idle cleanup for a rollback of self-hosted Claude Managed Agents, delete it from the running release's `.env`. The default limit of 7 days then applies, after which an idle session's `/workspace` files are deleted. To apply the change, wait until no session is running and run `docker compose up --build -d` in that release's Compose directory.

Copy wanted files beforehand, because sessions past the limit can lose them within minutes. Leave the line in place while you run 0.17.x or earlier, or until your idle limit has passed since a restore.